**Q: Claude Sonnet 5.5 accepts system-role entries mid-chat, so surely Claude Sonnet 5 does too? And which header switches it on?**

No on the first point, and no header is involved. Mid-conversation `role: "system"` messages in the Claude API's `messages[]` need no beta header, but Claude Sonnet 5 doesn't have them; use the top-level `system` field there.

The supported models are:

- Claude Opus 4.8, Claude Opus 5, Claude Opus 5.5 and Claude Opus 5.6
- Claude Fable 5, Claude Fable 5.1 and Claude Fable 5.2
- Claude Mythos 5, Claude Mythos 5.1 and Claude Mythos 5.2
- Claude Sonnet 5.5 and Claude Sonnet 5.6
- Claude Haiku 5.5

Availability also depends on the platform, so check that alongside the model ID.